Giving a Claude API request access to an MCP server from Java involves a server entry and a tool entry together. The server entry is made with `.addMcpServer(...)`. The tool entry is a toolset naming that server, written `.addTool(BetaMcpToolset.builder().mcpServerName(...).build())`. This pair is how the Java SDK sets up the MCP connector. As it is in beta, `BetaMcpToolset` and the request's `MessageCreateParams` are imported from `com.anthropic.models.beta.messages`.